**I copied a working query from Postgres into BigQuery and got a syntax error on `ILIKE`. I assumed `ILIKE` worked everywhere. Is that wrong?**

That assumption is wrong. The `sql-queries` skill in Anthropic's Data Analyst plugin (anthropics/knowledge-work-plugins) says that `ILIKE`, the case-insensitive pattern match, is not available in BigQuery. The skill does list it for PostgreSQL and Snowflake:

```sql
column ILIKE '%pattern%'
```

For syntax errors, the skill tells Claude to check for dialect-specific syntax, and `ILIKE` is one of its two examples. The second example runs in the opposite direction: `SAFE_DIVIDE` exists only in BigQuery, so a BigQuery query that uses it won't carry over unchanged to another dialect.